For customer support, feedback, CRM, ticket and help center workflows that run through Featurebase, the Claude marketplace lists a plugin that connects Claude to that service. The five areas come from the plugin's own description on its marketplace page, where it can be added to Claude. The plugin shares its name with the service it links to: Featurebase.